A genealogy site's agent chases a family line through census indexes, ship manifests and parish records, calling tools dozens of times per job. Some jobs wander down side branches and run far longer than intended. The developer's workaround counts tokens in application code and kills the run at a threshold, often before any write-up exists.

Task budgets on Claude Platform address this kind of long agentic task. A task budget gives Claude a token budget for the full agentic loop, covering the whole job rather than a single reply, which helps the model self-regulate.

The budget is advisory: it guides Claude and shouldn't be treated as a hard cutoff. It is also a separate control from the effort parameter, `output_config.effort` in the Messages API, which sets how many tokens Claude spends when responding to a request.